**Turning chatty replies into data for a recipe app**

Priya builds a recipe app in Ruby. She asks Claude to pull ingredients out of pasted blog posts, then hunts through the reply with regular expressions, because the JSON sometimes arrives wrapped in friendly sentences or with renamed keys.

Structured outputs in the Anthropic Ruby SDK fit this job. The feature constrains Claude's response to follow a specific JSON schema, which makes structured data easier to extract. Priya describes the shape she expects as a class inheriting from `Anthropic::BaseModel` and hands it to the request through the `output_config` parameter:

```ruby
class Ingredient < Anthropic::BaseModel
  required :name, String
  optional :amount, Float
end

message = anthropic.messages.create(
  model: "claude-sonnet-5-6",
  max_tokens: 1024,
  messages: [{role: "user", content: "Extract the ingredient: 2.5 cups of flour"}],
  output_config: {format: Ingredient}
)
```

The class now defines the format of the reply, so her regular expressions can go.